**Review comments on a launch runbook for a Linked billing app**

A developer submitted this runbook for a Claude Platform Linked billing app, an OAuth app that customers link their organizations to so that the app's requests can be billed to them. The developer's organization has invoiced billing: Anthropic sends it invoices for API usage, and it buys no prepaid credits.

```text
1. Build a homepage and enter it in the app's settings
2. Add the DNS record that proves the domain
3. Move every redirect URI onto the homepage's domain
4. Click Publish app
5. Wait for Anthropic's approval; set up client authentication meanwhile
6. Announce the launch
```

**Steps 1 and 2:** Neither is a publishing requirement here. An invoiced organization has no domain to prove, and its app can be published without a homepage.

**Step 3:** The redirect URI rule doesn't apply under invoiced billing, so the URIs can stay where they are.

**Step 4:** Spell out both clicks. In the Claude Console, click **Publish app**, and when the dialog box opens, click **Publish app** there as well. Add that the person doing this needs the Admin role.

**Step 5:** There are two errors. Anthropic conducts no review of this app, so there is no waiting period; publishing makes it live immediately, and any eligible customer can link to it. Client authentication also can't be postponed, because it has to be in place before you publish.

Revised version:

```text
1. Set up client authentication
2. Click Publish app, then Publish app in the dialog box
3. Announce the launch
```

**General comment:** Note at the top that Claude Platform OAuth is a Beta Service. Its endpoints, parameters, and behavior can change during the beta, and it might not be suitable for production use.